**What comes back: a field-by-field tour of a new deployment object**

Creating a scheduled deployment in Claude Managed Agents (beta) returns an object describing the recurring job that will start agent sessions. Here is one for a Friday evening schedule:

```json
{
  "id": "depl_01xyz",
  "status": "active",
  "paused_reason": null,
  "schedule": {
    "type": "cron",
    "expression": "0 20 * * 5",
    "timezone": "America/New_York",
    "last_run_at": null,
    "upcoming_runs_at": [
      "2026-05-09T00:00:00Z",
      "2026-05-16T00:00:00Z",
      "2026-05-23T00:00:00Z"
    ]
  }
}
```

**Top level.** The `id` identifies the deployment. In this freshly created example, `status` reads `"active"` and `paused_reason` is `null`.

**Echoed input.** Three fields under `schedule` repeat what the request sent: `type`, set to `"cron"`; `expression`, the cron string; and `timezone`. A cron expression resolves to minutes at best, so a schedule cannot be set in seconds. Developers using the C# or Go SDK write these names with capitals, as `Schedule`, `Expression` and `Timezone`.

**Added by the platform.** `last_run_at` is `null` on this new deployment. `upcoming_runs_at` holds the next fire times and is the field to read when checking that the schedule means what was intended.

Those times are in UTC, which can look wrong at first glance. The expression asks for 20:00 on Fridays in New York. In May that moment is midnight UTC on Saturday, so `"2026-05-09T00:00:00Z"` is the correct rendering of Friday, May 8 at 8:00 PM local time.

The list shows the schedule exactly as configured. Actual execution has jitter applied to distribute load, so a run's real start can differ from the timestamp shown.